After a trade show, a marketing engineer has a spreadsheet of new leads to load into a Zoom calling list, plus corrections for people already on it. He wants to send each set in bulk and assumes both requests end in the same suffix.

They do not. In the Zoom Auto Dialer API, as inventoried by the Zoom plugin for Claude (repository anthropics/knowledge-work-plugins), the entries in a call list are prospects, and the two batch operations have different paths:

```
POST  /dialer/call-lists/{callListId}/prospects/batch
PATCH /dialer/call-lists/{callListId}/prospects
```

Batch creation has its own dedicated path ending in `/batch`, with operation ID `CreateProspects`. Batch update, operation ID `UpdateProspects`, has no `/batch` suffix. He should not drop the suffix from the POST, because `POST /dialer/call-lists/{callListId}/prospects` is `CreateProspect`, which creates one prospect.